**Did a key fail while your receiver was down?**

An `external_key.failed` event sent during an outage of your receiver might have been dropped, leaving you unaware of a problem with a customer-managed encryption key. Check directly: list all of your keys and validate each. For keys with no event received, you can stop at a `success` result, provided Messages API requests aren't failing. This is the encryption key part of catching up on missed events in organization webhooks, a Claude API beta.